Three different hostnames for Claude turn up in the environment files of a property-management platform, and a new hire can't tell which one the maintenance-request summarizer should call. The team has decided to standardize on Claude Platform on AWS, the Anthropic-operated offering.

Each hostname belongs to a different integration with its own API format:

| Integration | Base URL | API format |
| --- | --- | --- |
| Claude Platform on AWS | `aws-external-anthropic.{region}.api.aws` | Claude API, `/v1/{endpoint}` |
| Amazon Bedrock (`bedrock-mantle`) | `bedrock-mantle.{region}.api.aws` | Messages API at `/anthropic/v1/messages` |
| Amazon Bedrock (`bedrock-runtime`) | `bedrock-runtime.{region}.amazonaws.com` | Converse / InvokeModel |

The summarizer should use `aws-external-anthropic.{region}.api.aws`, with its AWS region filled in, and paths of the form `/v1/{endpoint}`. Swapping the hostname isn't enough. The `/anthropic/v1/messages` path belongs to `bedrock-mantle`, and code written for Converse or InvokeModel needs its request and response shapes rewritten.